Fellow.ai, as its Claude marketplace listing describes it, connects Claude to a user's meeting ecosystem. The listing names three things that this connection lets the user do: search transcripts, pull key insights from meeting summaries, and track action items. The user does these with natural-language queries, meaning requests written in ordinary words. The description opens with the line "Access your meeting knowledge instantly."